The ClinicalTrials.gov connector is a remote connector for Claude that opens up ClinicalTrials.gov API v2. With it, Claude can search trials, analyze endpoints and support clinical, regulatory and patient-supporting research workflows. The registry behind it, ClinicalTrials.gov, is the world's largest clinical trial registry. It is managed by the National Library of Medicine (NLM) at the National Institutes of Health (NIH) and holds over 500,000 registered trials across 221 countries and territories. The integration depends on Claude's ability to use remote connectors.